**Is the agent done, or is it asking for a tool?**

Omar is building an inventory helper that can look up stock levels through a tool he defined. His loop shows every reply to the warehouse clerk as final, so the clerk sometimes sees half an answer and no stock figure.

The Claude Messages API separates the two situations with the response's `stop_reason` field, which gives the reason the response stopped. The value `"end_turn"` means the model reached a natural stopping point. The value `"tool_use"` means the model called one or more tools.

```json
{"role": "assistant", "stop_reason": "tool_use"}
```

Omar's loop should check this field first. On `"end_turn"` it can display the reply. On `"tool_use"` it handles the tool calls, and since there can be several, it must not assume exactly one. Six other values exist, including `"max_tokens"` and `"refusal"`, so anything other than `"tool_use"` is not automatically a finished answer.